**Q: A colleague mentioned `use_guid` as a way to hook our MCP server up to Claude without moving the Entra app to v2.0 tokens. What is it, and is there a catch?**

`use_guid` is a property of the `aud` optional claim in Microsoft Entra ID. Add that optional claim with the `use_guid` property on the API app registration before you add the MCP server URL as an Application ID URI, and the registration can remain on v1.0 tokens.

The catch is that `aud`, the token's audience, becomes the API app's Application (client) ID in every access token. Before making the change, confirm that every service that validates these tokens accepts that ID. Microsoft describes the option in its guide "Secure a Model Context Protocol (MCP) server with Microsoft Entra ID".